**"Who can assume these roles?" A conversation between two engineers**

Dana and Luis were looking over the IAM roles that let Anthropic reach an Amazon S3 bucket used as customer-owned storage for Enterprise Frontier Safeguards (EFS), a beta feature that keeps Sealed Safety Data in the customer's account.

**Dana:** Does the trust cover everything in Anthropic's AWS account?

**Luis:** No. The account is `804820989669`, but the calling role's name has to begin with `anthropic-storage-broker-`. Our `review` role looks for `anthropic-review-broker-` instead.

**Dana:** Is a matching name enough?

**Luis:** Three more conditions apply. The caller has to be in Anthropic's AWS organization, supply our external ID, and use a source identity from the set that role permits. The setup file from the Claude Console spells out each role's full policy.

**Dana:** We built ours with our own tooling. I'd like to tidy those trust policies.

**Luis:** When you copy one from the CloudFormation template, the external ID is the single edit, and its value comes from the **Your own tooling** option. In the permissions, we swap template references for our values, including the region and the KMS key ARN.

**Dana:** **Test setup** would flag a typo, surely.

**Luis:** It reads neither trust policies nor permissions, so comparing each role with the template is our job.

**Dana:** We have two Anthropic organizations. Which one connects the bucket?

**Luis:** The one whose workspaces will use it, since the roles accept no other organization's ID. Sign in there, open **Data retention**, select **Organization**, and click **Connect storage** under **Storage destinations**. If the dialog was started earlier, click **Finish setup**.